Script files, for example `.js`, `.ps1`, and `.bat`, came under one Claude Desktop download setting with the release of 2026-12-15, v19.28495.1, which also covered 19.28495.0. Administrators who had already chosen the value `all` should know that it was extended to include these files. The managed setting in question is `remoteFileDownloads`.